One codebase that retries Claude refusals on several clouds doesn't need a separate beta header per platform for fallback credit, the beta Messages API feature that lowers the cost of such retries. Suppose a service calls both Amazon Bedrock and Microsoft Foundry: a single header value covers the two, along with every other platform where the feature is offered. Two values have that reach. The older is `fallback-credit-2026-06-01`, and the newer, which the service can set everywhere, is `fallback-credit-2026-07-01`.